SOC 2 Type II certification is one of two assurances that Anthropic's financial services guide to building autonomous AI agents cites when discussing trust in Claude. The other is a guarantee that a customer's data never trains the model. With these two in place, the guide says, financial institutions can deploy AI without compromising security or intellectual property. Both appear under the guide's heading "Building trust with explainable AI".